**Pull request description: nightly replay of saved agent conversations**

*What this adds.* A scheduled job runs `drop_block_probe.py` over `captures/`, a folder of Claude API requests saved from our Claude Haiku 5.5 agent. That model has preserved thinking: the API ties each `thinking` block to the `system` prompt, tools and messages before it, and either drops the block (`drop_block`) or rejects the request (`error`) once that history has been edited.

*Steps, cheapest first.*

```text
python3 shared/preserved-thinking-migration/drop_block_probe.py captures/ --dry-run
python3 shared/preserved-thinking-migration/drop_block_probe.py captures/ --yes --count-tokens --mode error
python3 shared/preserved-thinking-migration/drop_block_probe.py captures/ --yes --json probe.json
```

Line one validates the capture and prints the plan without sending. Line two is free: it uses the token-counting endpoint, and each 400 marks a break. Line three is the billed `drop_block` replay, with one conversation per file. A fourth variant, `--yes --mode error`, is also billed and returns the 400 text; we run it by hand when we want that wording.

*Notes for reviewers.*

- Please keep `--yes` on lines two and three. It is the permission to send. Without it no request reaches the API, and a bare invocation only shows the plan and stops, so nothing is tested.
- The job fails on any non-zero status. The probe returns 0 for no break, 1 when a conversation was inconclusive and 2 when one or more conversations broke. These numbers carry no severity order, so a test such as "fail only at 2 or above" is wrong. The diff script `prefix_diff.py`, which compares consecutive requests, uses 1 for any mismatch or chain break.
- The secret is a dedicated key from the organization that produced the captures. Another organization's key would leave the replay undiagnosed and tell us nothing about our harness.